**What Markifact's AI Search Visibility MCP checks**

Markifact's AI Search Visibility MCP is the tool described in the Claude marketplace listing for the plugin AI Search Visibility by Markifact. According to Markifact's listing, it checks how five AI services answer about a user's brand. Those five are ChatGPT, Gemini, Perplexity, Claude and Google AI Mode. This check is one part of the plugin's stated purpose, which is to measure and improve AI search visibility in Claude.